Listing a user's sites and fetching stats, pages, referrers and countries from Savri web analytics each has a dedicated tool that Claude can call. Sites are covered by `savri_list_sites`, stats by `savri_get_stats`, pages by `savri_get_pages`, referrers by `savri_get_referrers` and countries by `savri_get_countries`. All five site and traffic tools are part of the Savri Claude Connector, listed in the Claude marketplace on claude.com.